**Why a custom style looks nonexistent from the mobile app**

A turn that reaches a Claude Code session from the mobile app or web through Remote Control, or through a relayed message, might not come from the account owner. On those turns only built-in output styles can be listed or chosen, and naming a custom style is treated like naming a style that doesn't exist. You can still pick a built-in one, for instance with `/output-style concise`. The `/output-style` command attaches this notice to style lists and unrecognized names:

```text
Custom output styles can't be selected over Remote Control or from a relayed message. Select one in the session itself, or pick a built-in style here.
```